There is no chat box in a podcast host's show-notes generator. Creators upload an episode transcript and paste a guest's website link, and Claude drafts the notes. The developer assumes that nobody can give Claude orders, until a line buried in a guest's page changes what the draft says.

Files, transcripts, and web pages can carry hidden instructions, a problem called indirect prompt injection. An offering that aims to be non-promptable on Claude Platform needs limits that the product enforces, and protecting against hidden instructions is one of the guardrails that limit instructions.

The guardrail has two parts. The developer follows Anthropic's guidance on indirect prompt injection, and connects only the tools and data that the task needs. If writing show notes doesn't require the billing records or a publishing tool, the generator shouldn't have them connected.